# Who can change what: a reference for Claude Enterprise project tags

A project tag in Claude Enterprise is a spend category such as `cost_center`, and each tagged project stores one value in it. Control over tags is divided among several parties.

**Project editors.** Anyone able to edit a project can change its tags, and can clear a tag unless it is required. A requirement on projects affects only new projects created on the web. There, the required value can be swapped for another but not removed.

**Creators, on the new version of projects (beta).** Here the editor rule narrows: only the person who created the project, or an Admin API key, can tag it.

**Admin API keys (beta).** A key with `read:project_tags` and `write:project_tags` can do three things: list the organization's tags, add values to a tag's list, and set a project's tags. It can also remove a required value that the web interface would keep. It cannot create a tag, archive a value or create a project.

**Owners.** Creating tags and managing their values falls to the Primary Owner, Owners, and custom roles with Owner access or with Tags set to "Can manage."

**Nobody.** Some actions have no route at all:

- locking a tag
- renaming a tag or a value
- setting a spend limit by tag
- splitting spend across tags, or across two values of one tag
- putting more than 16 tags on one project
- tagging a new-version project protected with trusted devices, which isn't possible yet

Separate tags such as `cost_center` and `client_matter` can sit on the same project within the limit of 16. Upgrading a project to the new version copies its tags, but a project upgraded on or before November 30, 2026 may need them added again by its creator or through the API.